**Q: I want to sketch my own feature for the email agent demo, modeled on its example dashboards. Is it one file per feature?**

No, each example is built from four kinds of files. In the UI State and Components Specification for the email agent demo in anthropics/claude-agent-sdk-demos, a design spec rather than shipped behavior, a use case has one UI state template (`.ts`) that defines the data, several components (`.tsx`) that draw that same data in different ways, actions (`.ts`) that change or export it, and listeners (`.ts`) that update it automatically from emails. The Financial Dashboard shows the pattern: `financial-dashboard.ts` is the state, `spending-chart.tsx` is one component, `add-expense.ts` is one action, and `finance-email-tracker.ts` is the listener.